As a legacy API for Claude Console organizations, the Usage and Cost API returns an organization's historical API usage and cost data programmatically and at a granular level. Its data resembles what two Claude Console pages display: the Usage page at `platform.claude.com/spending/api-usage` and the Cost page at `platform.claude.com/spending/cost`. For new integrations, the Usage and Cost Analytics API (beta) is the recommended replacement.